**Don't join streaming deltas by hand in Java**

Suppose a chat service streams Claude's reply and afterwards wants to log token usage, see why generation stopped and find any tool calls. Appending each delta, meaning each incremental fragment of the response, to a string builder is the wrong approach with the Anthropic Java SDK. The SDK already includes a helper that consumes the stream events and produces the final message with content, tool calls, stop reason and usage. That helper is `MessageAccumulator`. Feed it the events with `accumulator::accumulate`, read the stream to its end, and call `accumulator.message()`. For `client.beta().messages()`, the counterpart is `BetaMessageAccumulator`.